**Recent Claude Code session missing from the analytics response**

*I finished a Claude Code session ten minutes ago and then called the Claude Code Analytics API for today. My activity isn't there. Is something broken?*

That is expected behavior. Data in the Claude Code Analytics API typically shows up within 1 hour after the user's activity completes, and responses deliberately include only data that is more than 1 hour old. A session from ten minutes ago falls inside that excluded window.

The cutoff exists to keep pagination consistent when you walk through results using the `next_page` cursor. Query again once the activity is over an hour old. When you schedule an export, allow for that hour so the most recent activity is eligible to appear.